Hannah oversees software spending at a consultancy. Her administrator turned on usage reporting centrally, and Claude Code cloud sessions now appear in the company's dashboards. The analysts, who do their work in Cowork, are missing entirely, and Hannah asks whether a typo in the central setup is to blame.

A correct setup gives the same result. The administrator placed `CLAUDE_CODE_ENABLE_TELEMETRY` and the `OTEL_*` variables in the `env` block of the organization's server-managed settings, which Claude Code fetches at startup wherever they apply. Cowork sessions don't receive server-managed settings, so that `env` block doesn't configure their telemetry.

Cowork telemetry is configured separately from Claude Code's server-managed OpenTelemetry export, and editing the server-managed block won't bring the analysts into the data. Claude Tag sessions are another exception to that route: they take their telemetry variables from the cloud environment's environment variables.